`JsonSchemaLocalValidation` is the subject of a repository-specific rule in the REVIEW.md of anthropics/anthropic-sdk-java. Any public function that derives a JSON schema from a `Class` must take a parameter of that type. The parameter must come last, and its default must be:

```java
JsonSchemaLocalValidation.YES
```

A function with no such parameter, with one in another position, or with one that lacks this default is reported as Important.